A travel-booking bot lets Claude search flights, read the results and search again. The developer's loop merges everything after each search into one follow-up message, and the Claude API answers:

```text
messages.{i}.content: thinking blocks may only be in `assistant` messages
```

Thinking, Claude's reasoning before it responds, works inside a tool-use loop, where the application runs the tools Claude calls and returns results. In that loop the application also sends the thinking blocks back. Here the merge placed one in a `user` message, so the developer moves it back to the assistant message it came from.

Each assistant turn should return exactly as received, with any `redacted_thinking` blocks. Thinking with tool use also has rules for changes during a turn, for tool choice and for where thinking appears, so the developer should check those before altering the loop further.